# Rolling back leaves a batch of newer blocks to handle

An hour ago your code altered a message in a Claude conversation, and a few turns have run since with invalid thinking dropped. Restoring the original message makes the earlier thinking valid once more, because preserved thinking checks each block against its preceding content. The same check now rejects thinking generated during that hour. Delete those blocks, or keep `prefix_mismatch_behavior: "drop_block"` under `thinking.block_binding` with the beta header `thinking-binding-controls-2026-08-01`. For a recent change, this undo is an alternative fix for the "bound to a different conversation" error.